**Migration log: Java and Go services on Claude API version `2026-10-21`**

**Morning, the Go service.** The Anthropic Go SDK release for this API version needs Go 1.25 or later, so I raised the build image first. Next I searched for `vertex.DefaultVersion` and `bedrock.DefaultVersion`, which the release removes, and deleted our references to them.

**Afternoon, the Java service (SDK v2 to v3).** The work here was getters that used to return a value or `null` and now return an `Optional`. I sorted them into two groups.

The first group kept its names. On `AnthropicBackend`, `apiKey()` and `authToken()` give an `Optional<String>`, matching what `apiKey()` on `AwsBackend` and `BedrockMantleBackend` already did. The group also includes `apiKey()` and `awsCredentialsProvider()` on `BedrockBackend`, `filename()` and `mimeType()` on `McpResourceFile`, `detail()` on `CredentialSource`, and `body()` on `HttpRequest`. Each null check became `isPresent()`.

The second group was renamed as well:

| Class | v2 | v3 |
| --- | --- | --- |
| `FoundryBackend` | `getResource()` | `resource()` |
| `RequestOptions` | `getResponseValidation()` | `responseValidation()` |
| `RequestOptions` | `getTimeout()` | `timeout()` |
| `RequestOptions` | `getFollowRedirects()` | `followRedirects()` |
| `RequestOptions` | `getFallbackState()` | `fallbackState()` |
| `RequestOptions` | `getOpenTelemetry()` | `openTelemetry()` |

One edit shows both groups, with `file` an `McpResourceFile` and `backend` a `FoundryBackend`:

```java
// Before
String filename = file.filename();
if (filename != null) {}
String resource = backend.getResource();

// After
Optional<String> filename = file.filename();
if (filename.isPresent()) {}
Optional<String> resource = backend.resource();
```